Sam consults for several clients who want Claude to answer questions from their documents, and each client already uses a different database or framework.

The task is retrieval-augmented generation (RAG), and the Claude Cookbook published third-party integration recipes for it in early 2024. "Retrieval-augmented generation using Pinecone" (February 2024) connects Claude to the Pinecone vector database. From March 2024, "How to build a RAG system using Claude and MongoDB" builds a chatbot, "Claude RAG agents with LangChain v1" uses that framework's agent patterns, and "RAG pipeline with LlamaIndex" builds a basic pipeline.

Two more LlamaIndex recipes from March 2024 handle harder cases. When a client keeps separate indices, RouterQueryEngine routes each query to a different index. When a question is complex, SubQuestionQueryEngine decomposes it into sub-questions across multiple documents. Sam picks the recipe that matches each client's stack.